A `Role` enum case gets different treatment depending on where it appears in code for the Claude API PHP SDK at API version `2026-10-21`. Handed to `withRole()`, it triggers a runtime `TypeError`, because that method accepts only the string. Placed under the `'role'` key of a message array, it still works, but PHPStan reports it, so write the string there. Giving a message another role is done by building that role's class, such as `AssistantMessageParam`.